**Subagents and background sessions don't escape worktree checks**

Delegating to a subagent does not lift the limits on a Claude Code session that is isolated in a git worktree, a separate working directory on its own branch. Any subagent spawned from it is held to the same rules, as is a subagent given its own worktree. Starting the session in the background instead of interactively changes nothing either. What gets protected is the repository where Claude Code was launched, plus the main checkout behind a linked worktree. These rules are Claude Code's worktree isolation checks.